A Tax or VAT ID typed into the optional field during Claude Team plan signup needs to be correct. When the ID is entered correctly, the person is able to proceed with signing up for the Team plan. The field itself appears only after an address eligible for tax purposes has been provided earlier in the signup process.